A freelance developer, Mei, juggles eight client repositories on one laptop. She has pasted the same paragraph about her commit message format and code style into each one, and the copies have drifted apart.

Claude Code's user-level rules fit better. Rules are instructions split into topic files, and those placed in `~/.claude/rules/` apply to every project on the machine. The format matches a project's `.claude/rules/`, so Mei can move her text into one home-directory copy.

Frontmatter decides when a rule loads. A rule without `paths:` frontmatter loads at session start, which suits her commit format. A rule with `paths:` loads on demand for matching files, which suits style notes for one kind of file.

Rules are guidance that Claude Code doesn't enforce. For behavior that must be enforced, Mei should use hooks or permissions.